**Checking whether a tool call supports file uploads or downloads**

Whether the client can send or receive files is stated call by call, so a Claude connector's MCP server checks each `tools/call` request. Assume no support for either direction when the request uses a revision older than 2026-07-28. Treat the experimental `io.modelcontextprotocol/files` extension as undeclared if a `revision` field appears with a value you don't recognize. Otherwise look for `upload` and `download`, of which a call can have both, one, or none. They appear in `params._meta` under `io.modelcontextprotocol/clientCapabilities`, shown here with `upload` only:

```json
{
  "io.modelcontextprotocol/clientCapabilities": {
    "extensions": {
      "io.modelcontextprotocol/files": { "upload": {} }
    }
  }
}
```